Railway brings three kinds of operational information together in one place: logs, metrics and deploy history. Its Claude Marketplace listing pairs this with scaling under the heading "Observe and scale". As traffic grows, a developer on Railway can add replicas, meaning more running copies of a service, or can raise CPU and memory.